Some agents run indefinitely, keep track of context from one session to the next, and act without anyone directly supervising them. Agents with these stateful and proactive traits are called always-on agents in William Hu's Claude Platform guide of November 13, 2026, titled "Building always-on agents." Their core loop is no different from that of other agents. Hu locates the difference in an architecture of primitives, or basic building blocks, that govern three things: waking the agent, carrying information between runs, and getting its work to the user.